**I already have a GTK desktop app on Linux and want to add Zoom video to it. Does the Zoom plugin for Claude have anything for that case?**

Yes, it does. The Zoom plugin, found at `partner-built/zoom-plugin` in the `anthropics/knowledge-work-plugins` GitHub repository, includes an example called "Qt/GTK Integration (Linux)" in its video-sdk skill. The file is `skills/video-sdk/linux/examples/qt-gtk-integration.md`. It describes the pattern to use when you embed the Zoom Video SDK for Linux into an existing native desktop UI, such as one built with Qt or GTK. In its own words, "Use this pattern when you are embedding the Linux SDK into an existing native desktop UI." An app like yours, which already has its own native interface, is the situation that the example targets.